# Reference: what an eval hill-climbing run keeps on record

Hill-climbing improves a Claude-powered app against a fixed eval over numbered rounds. Its records live in a flow directory. The *analyzer* is the subagent that studies train-split cases and proposes a change.

| Record | Contents | Use |
|---|---|---|
| Environment fingerprint | Repo commit, lockfile hash, local patches or stubs, disabled tools, model id | Recorded with the baseline and re-verified before each round's run |
| `results.jsonl` | Every metric's per-case score | Train rows go to the analyzer |
| `trajectory/scores.tsv` | Each case's movement across every prior round | Train rows go to the analyzer |
| `vN/change.md` | Rationale for the round's change | Cites the specific traces behind it |

**Fingerprint.** A mismatch calls for a new baseline run of the unmodified app, because any comparison with the old one is broken.

**Analyzer inputs.** Alongside those score rows and the previous round's train traces, the analyzer receives the current version of the artifact, the scope and off-limits list, and the metric the round targets. For round 1, the target is the stated goal together with the guardrail metrics it must hold.

**Analyzer output.** Scores guide which transcripts it opens. A case that stays flat in `trajectory/scores.tsv` is one lead. Sorting by the target metric, diffing low and high scorers, and correlating across metrics are others. The result is a proposed change with a short rationale.

**Reports.** The full or lite report builder can run before any round has finished. With one variant on disk (only `baseline/`, or no `_state.json` yet), the full viewer offers the Evals and Transcripts tabs, and Summary stays hidden until a second variant arrives.